A puzzle publisher's crossword checker has a narrow job: read a submitted grid file and flag clues that do not match their answers. Its Java developer has been switching off unneeded tools one at a time and is never certain that the list is complete.

Anthropic recommends the opposite direction for Claude Managed Agents (beta): begin with the tools off and add back what is required. The agent toolset has a `default_config.enabled` setting, written `defaultConfig.enabled` in Java and PHP and `DefaultConfig.Enabled` in C# and Go. She sets it to `false`, then enables only the tools the agent needs, in this case what it takes to read the grid.

The result is the smallest tool set that does the job, and the configuration now names the tools she chose to turn on.